Zillow is listed in the Claude marketplace on claude.com as a plugin, at the address claude.com/marketplace/plugins/zillow. The listing carries an "Add to Claude" link and sums the plugin up in one line: "Search homes, rentals, neighborhoods, and affordability." Those four subjects cover homes, rental properties, real estate information about neighborhoods, and calculations of what a buyer can afford.